A QA tester, Omar, grades chatbot replies by exact string matching, so good answers fail for harmless rewording. He wants grading that follows meaning yet still catches vague replies.

The Claude Cookbook's retrieval augmented generation (RAG) guide from July 2, 2024 uses a language model as judge. Its prompt supplies the question, a reference answer and the generated answer. The judge is told to ignore wording differences but to fail missing critical information or direct contradictions.

In the recorded run, Claude 3.5 Sonnet judged answers written by Claude 3 Haiku. It marked answers correct when they added detail or phrased things differently without contradicting the reference; one answer elaborated on Voyage AI's models and passed. It marked an answer incorrect when it offered general testing best practices instead of the reference's specific steps, which were clicking 'Add Test Case' in the Anthropic Evaluation tool and filling in variable values.